Every afternoon Hana, a frontend developer, runs her project's formatter by hand over the files that Claude Code touched, because otherwise the style drifts. She wants that pass to disappear from her routine.

Auto-formatting after edits is the most common Claude Code hook. A hook is a command that Claude Code always runs at a given point in its lifecycle. Hana needs the `PostToolUse` event, which runs after a tool call completes, together with a matcher, the setting that chooses which tools the hook applies to. A matcher of `"Edit|Write"` makes the hook fire after Claude uses the Edit or Write tool. The hook's command runs whichever formatter her project uses.

She adds the hook to `settings.json`. To test it, she asks Claude to edit a file and then checks that the file was reformatted.